Dele volunteers as webmaster for a community choir and wants to find an accent color for the concert announcements. He has a vague idea of a muted teal and wants to adjust it by eye until it looks right.

The Playground plugin for Claude Code, in the GitHub repository anthropics/claude-plugins-official, creates playgrounds: self-contained HTML files with controls, a live preview and a prompt to copy back into Claude. Its playground skill includes a design-playground template that assigns a control to each kind of design decision. For colors, the template calls for three sliders: hue, saturation and lightness. Its examples of such decisions are shadow color and accent color, so Dele's case is covered directly. He would move the hue slider toward teal, lower the saturation, set the lightness while watching the preview, and then copy the resulting prompt.